The structured outputs feature of Claude Platform ties the shape of Claude's response to a JSON schema. The developer supplies that schema as part of the request, and the response follows it. If the schema describes an invoice with an invoice number, a date, a customer name, line items and a total, the response is JSON in that form, which application code can read field by field. The feature has stable status on the Claude API.